# Get Chat Project Usage: method, URL and access

Get Chat Project Usage is an analytics endpoint of the Claude API. It reports activity metrics for each chat project in an organization, sorted by project ID, with cursor-based pagination. A client calls it with an HTTP GET request:

```
GET https://api.anthropic.com/v1/organizations/analytics/apps/chat/projects
```

Two conditions apply. The organization must be on a Claude Enterprise plan, and the API key used for the request must carry the `read:analytics` scope.